**Five mistaken beliefs about Claude's Message Batches API, corrected**

The Message Batches API (`POST /v1/messages/batches`) accepts many Messages API requests at once and processes them asynchronously. Several wrong assumptions about it turn up in project plans.

**"The discount covers only some tokens."** It covers all token usage. Batched requests cost 50% of standard prices.

**"A batch can be as large as my dataset."** One batch holds up to 100,000 requests or 256 MB. Both figures matter: 30,000 requests with long documents might exceed 256 MB while staying far below the request ceiling. A larger job has to be divided among several batches.

**"Batches always take a full day."** Twenty-four hours is the maximum, not the norm, and most batches complete within 1 hour. The opposite belief is also wrong, since a schedule that depends on a one-hour finish ignores the batches that run longer.

**"Results stay available indefinitely."** They are available for 29 days, and the count starts when the batch is created, not when it finishes. Output needed for longer should be copied into your own storage.

**"Batching means plain text prompts only."** Most Messages API features work in a batch, among them vision, tools and caching. The exceptions are specific. A batch request can't set `stream`, `speed`, `fallbacks` or `max_tokens: 0`, and it can't use async tools, meaning the wait tool or `status` on a `tool_result`. A request that depends on one of those does not belong in a batch.